`@Claude !restart`, sent in a Claude Tag channel, is how that channel gets a new session after an administrator changes the cloud environment's network allowlist. It matters for OpenTelemetry because Claude Code's telemetry export doesn't pick up allowlist changes in a session that is already running. For other Claude Code cloud sessions, the equivalent step is starting a new session once the allowlist has been edited.

```text
@Claude !restart
```